**`usage.service_tier` didn't say `"priority"` on one of my responses. So that request didn't qualify for Priority Tier, right?**

Not necessarily. On the Claude Messages API, `usage.service_tier` shows the tier that was actually assigned, which is a different matter from eligibility. A request can be eligible and still be over the limit.

To detect eligibility, look for the `anthropic-priority-*` response headers, such as `anthropic-priority-input-tokens-remaining`. They come back on `service_tier="auto"` requests to a model with a Priority Tier commitment, and their presence shows that the request was eligible even if it was over the limit. Log both signals: the headers for eligibility, and the `usage` field for the outcome. Priority Tier needs an existing commitment, and service tiers are legacy.